**When should a client send its confirmation?**

As soon as the call itself appears on the stream. An idle session is an unreliable prompt in Claude Managed Agents (beta), because async tools or open workflow runs let a session remain `running` while a call awaits approval. Building the approval logic around `session.status_idle` misses that situation. Inspect each incoming tool call instead, and reply with `user.tool_confirmation` whenever `evaluated_permission` equals `ask`. The check applies to three event types: `agent.tool_use`, `agent.mcp_tool_use`, and `agent.custom_tool_use`.